Industry and headcount are the two values that the lead-triage skill in Anthropic's small-business plugin needs when it enriches a lead from an email domain. An owner connected to Apollo gets them as `industry` and `estimated_num_employees`, returned by a per-domain call to `apollo_organizations_enrich`. An owner connected to Clay gets them from the company data points returned by `find-and-enrich-company`, also called per domain; where Clay's connector offers batching for the whole set, the skill goes through `find-and-enrich-list-of-contacts`.